"Channel overrides workspace, workspace overrides default." A developer at a book publisher wrote that one rule into a preview tool that predicts how Claude will act in each editorial Slack channel. Editors report that the preview drops the workspace's instructions, which Claude still has.

The single rule is the bug. Claude Tag, which is Claude working as a teammate in Slack, keeps settings at three levels: the organization's Slack defaults in claude.ai, each workspace, and each channel. Every setting has its own values, limits, and inheritance rule. A channel can turn Claude on while its workspace keeps Claude off, but a channel's instructions add to its workspace's instructions.

With the Claude Tag API (beta, Claude Enterprise only), she should treat `enabled`, `instructions`, `model`, `environment_id`, `guest_policy`, and `reply_mode` individually and look up each rule. A channel's `settings` field holds only what the channel stores, not what it inherits.